REVIEW.md in anthropics/anthropic-cli, the repository of the `ant` CLI, has a casing rule: a new hand-written public name, parameter or option with a word in the wrong case is reported as Important. In PascalCase and camelCase, an initialism must be in capitals unless it starts a camelCase name, and a product name that isn't an initialism must keep its capitals. Its examples of correct casing are:

```
APIKey
UserID
GitLab
```

A name is exempt if it overrides or implements an existing one, or is the same option on another client.